**A teammate's attempt to edit a workspace's data settings was turned down right after we adopted an EFS policy. Bug or by design?** *I assumed the policy only filled in defaults on the creation form.*

That refusal is expected if the edit conflicted with the policy. Enterprise Frontier Safeguards (EFS), in beta on Claude Platform, lets an organization set a **Policy for new workspaces**, and Anthropic enforces it by refusing any request to create or change a workspace that breaks it. For example, if the policy names one specific bucket, a request to create a workspace with a different bucket doesn't go through.

Enforcement acts on requests. Saving the policy doesn't reach into workspaces that already exist, so their settings stay as they were. Compare your teammate's edit with the policy on the Claude Console's Data retention page, with **Organization** selected at the top.